The eval-audit-and-sweep skill in Anthropic's cwc-workshops repository holds guidance and example snippets only. It ships no runnable scripts, and the reason it gives is that every eval framework is structured differently. Claude is instead expected to read the user's eval code, apply the principles in the skill's reference files, and write whatever glue code that codebase needs. The skill's final step, "Adapt, do not transplant," adds that the code fragments in the reference files illustrate the pattern and must be reshaped to fit the user's framework, not dropped in.